**`compaction` and `context_management` are mutually exclusive per request**

The `compaction` parameter asks the Claude Messages API for an on-demand conversation summary, a beta feature behind the `compact-2026-09-04` header. It can't be sent on the same request as `context_management`, the field used for threshold compaction and context editing. A second restriction affects later turns. The summary comes back as a signed `compaction` block, and threshold compaction (`compact_20260112`) can't run on any request that carries such a block. A compaction request therefore includes this parameter and omits `context_management`:

```json
{
  "compaction": {"type": "summarize"}
}
```